# Worked Example: One Working Session Under Dazzer's Skills

Dazzer is a Claude marketplace plugin that gives a person and their team's AI tools a memory to read from and save to. Its rules arrive as skills. This example follows an imagined session and names the skill that the marketplace listing assigns to each moment.

**The session opens.** The entrance to the memory is `using-dazzer`. It lays out the verbs that read, save, correct, confirm, forget and track the work, and it covers both checking before answering and saving what settles with its source.

**The person asks what the team decided about a launch date.** Here `checking-before-answering` applies. A question gets one live answer drawn from what is recorded, and each claim is anchored in a returned record. Had the person asked about a topic, the rule calls for the whole picture; for a name, it calls for the record.

**The reply is written.** Under `talking-with-the-person`, the reader is named first and the answer or next action leads. The words are plain and sized to the need, without jargon or padding.

**The person settles a new decision.** This is one of the boundaries in `capturing-what-settles`, the others being a settled fact, a settled correction and a finished task. The skill covers confirming what the memory already holds and saving what is new.

**The session resets.** The `keeping-your-place` skill describes how the agent's working place survives a reset, a compaction or a fresh session, and it treats that continuity as part of what the person installed Dazzer for.